The Anthropic API key can be supplied to an SDK client in two ways, according to the evaluation output in the Claude Cookbook's "Retrieval augmented generation" guide (July 2, 2024). One option is to set it as an environment variable named `ANTHROPIC_API_KEY`. The other is to pass the key directly when creating the Anthropic client.